**What's a channel rule in Claude Tag, and does it lock a Bundle in any way?**

A channel rule applies a Bundle to channels by name. For the Claude Tag API (beta, Claude Enterprise only), it locks nothing: you can keep changing the Bundle's contents, just as you can for a Bundle attached to channels, group direct messages, workspaces, or your Slack defaults (Claude Tag's **Slack** page in claude.ai).

The rule does narrow one permission in claude.ai. Organization owners and Claude Tag admins can normally both delete Bundles, but a Bundle that a channel rule applies can be deleted only by an organization owner.